# Troubleshooting: Claude Desktop refuses an SSH host key

**Symptom.** An SSH session in Claude Desktop won't connect, and one of these messages appears:

- `Host key changed or not trusted` or `Host key changed`
- `<host>’s host key is not trusted` or `<host>’s host key has changed`
- `SSH host key verification failed` or `Host denied (verification failed)`

**Meaning.** The host key is the key that a machine presents to identify itself when you connect over SSH. Each of these messages says that Desktop refused the key it was shown.

**Risk.** There are two explanations for a new key, and the message alone doesn't separate them. The machine may have been rebuilt or reinstalled, or something may be intercepting the connection. If you have connected to this machine before and nothing on it has changed, don't connect.

**Fix.** Check the key before your next attempt. The route depends on what Desktop offers:

1. **A Review new key button.** Select it and compare the displayed fingerprint with the machine's own. On a match, select **Trust new key**, which replaces every key saved for that host. On a mismatch, select **Cancel** and stay disconnected. If another person manages the machine, report the fingerprint that Desktop displayed to them.
2. **A named command or setting.** Do what Desktop says, and trust a key only when its fingerprint is the same as the machine's own.
3. **Nothing usable.** Check the key from a terminal with `ssh` when Desktop offers no button, command or setting, when it shows `Couldn’t show the new key`, or when it refuses the key again.

Some causes and steps differ if your organization runs Desktop on a third-party provider such as Amazon Bedrock.